**Q: A crisis banner popped up in Claude while I was talking about my brother. I'm fine myself, it's him I'm scared for. Are those helplines only for the person who's struggling?**

No, you can contact them too. Crisis helplines, like the ones Claude points to in its support banner, also help people who are concerned about someone else. A crisis helpline is a free service staffed by trained responders, and one of them can offer guidance on how to approach the situation with your brother and how to be helpful to him. You can find a helpline at claude.findahelpline.com.

If your brother is in immediate physical danger or has an active injury, contact emergency services, such as 911 in the US and Canada or 112 in much of Europe.